Public benchmark scores and real developer reception of models had stopped lining up, or so Nate Schmidt's team at Cursor noticed over time. Their response, described by Anthropic in July 2026, was to build an in-house evaluation reflecting how engineers really write prompts: messily and with much left unspecified. The result is CursorBench, the internal benchmark that Cursor applies to all models.